A chess-training startup has two opinions in the room. One engineer wants all future Claude Platform workspaces writing to a single shared bucket. The other is content with any bucket the company owns, as long as each workspace uses a company encryption key.

Both positions can be expressed in the **Policy for new workspaces**, a setting of Enterprise Frontier Safeguards (EFS, in beta) on the Claude Console's Data retention page under **Organization**. The policy can:

- require that Anthropic Human Review is on, or that it is off, under **Who reviews flagged cases?**
- require customer-owned storage (the company's own bucket) or a customer-managed key (one created in its own key management service)
- name one specific bucket or key

The first engineer would name the bucket, and the second would use the general requirements. Either way, the bucket or key must be added or registered before the policy requires it.